**What comes back after creating a user profile on the Claude API?**

*I'm writing a type for the response of `POST /v1/user_profiles` and want the top-level keys.*

A successful (200) Create User Profile response is an object with `"type": "user_profile"`. Its other top-level fields are `id`, `access_type`, `created_at`, `updated_at`, `enforcement_actions`, `enforcement_status`, `external_user_details`, `metadata`, `name` and `programs`. The `id` is the value you send on requests made for that end customer.

When modelling it, allow `name` to be `null`, since it stays that way until your platform supplies one. `programs`, the profile's standing in Anthropic programs such as the Cyber Verification Program, is present when the request sends no user-profiles beta header. Under `user-profiles-2026-09-04` and earlier beta headers you get `trust_grants` instead.